# Which MCP App views Claude can reach with an app tool call

An MCP App is an interactive UI that an MCP server displays inside Claude, and a view is one rendered instance of that UI. An app tool is a tool registered in the view's script so that Claude can change what the view shows, for example by adding milk to a shopping list on screen. App tools aren't available in every organization or conversation. Where they are available, three things about the view decide whether Claude can call them.

**The connector behind the view.** The view has to come from a remote connector. A view served by a local server, such as one listed in the Claude Desktop configuration file, gets no app tool calls from Claude.

**The place where the conversation runs.** Developers should test app tools in Claude on the web, in a conversation with the unified Claude experience, which combines chat and Cowork. On Team and Enterprise plans this experience is controlled by an Owner or Primary Owner, through the **Chat and Cowork unified** setting under **Organization settings > Capabilities**.

**Whether the view is loaded.** A call goes only to a view that is loaded in the Claude page the user has open. When the view isn't loaded there, the call isn't sent, and Claude receives an error result stating that.

Loading also affects state. A view that loads again starts from the app's HTML, so in the shopping list example, items held only in the view don't carry over. Anything the app needs to keep belongs on its MCP server.